How a large job gets divided among agents, and what happens if one of those agents fails, are both matters that a developer can steer in Claude Managed Agents. The session's agent writes the coordinating program for the work you describe, and your guidance can shape how the execution proceeds. That execution is a workflow run, part of the dynamic workflows beta feature.